# Intuit QuickBooks in Claude: an overview

Intuit QuickBooks in Claude is a plugin that brings bookkeeping work into a Claude conversation. With it, a person can categorize transactions, reconcile accounts, and manage bills in QuickBooks directly from Claude. It is offered in the United States on web and desktop for all Claude plans, and some features depend on the person's QuickBooks plan. On Team and Enterprise plans, an Owner or Primary Owner has to add the plugin and connector first.

## Relation to the older connector

An older QuickBooks connector for Claude also exists, and the plugin is not the same thing. The plugin runs on a new Intuit QuickBooks connector, and it comes with skills for common bookkeeping tasks. It also gives Claude the ability to read and update the general ledger, which is the main record of a business's transactions.

## Questions the plugin answers

Three kinds of business questions fit the plugin well:

- **Late invoices.** Asking "Which customers owe me money?" identifies who hasn't paid, and Claude can draft a reminder email.
- **Cash.** Asking "Can I cover payroll this month?" checks whether there is enough for payroll and bills.
- **Performance.** A person can request the profit and loss or the cash flow and then ask about anything that looks off.

For overdue bookkeeping, a starting prompt is "Catch me up on my books for November."

## Limits

Claude can make mistakes. Because the plugin can write to QuickBooks as well as read from it, each proposed change should be checked before it is approved. Financial and tax decisions belong in a conversation with a qualified accountant.